The Model plan, signed off at the feasibility gate of Anthropic's Claude Code Migration Kit, decides which models run the survey build step. Under `prompts/05-survey-build.md`, fixers (which write patches for build errors) run on the model filled into `[fixer model]`, and reviewers (which check each fix) run on the model filled into `[reviewer model]`. If either simply inherits the session's default model, the prompt counts that as a deviation, and it has to be logged.